**`Not signed in to the Cloud gateway — run /login.`**

This Claude Code error fails a developer's requests when two conditions hold together. First, the machine's managed settings, which an administrator deploys, contain `forceLoginMethod: "gateway"` or `forceLoginGatewayUrl`. Second, the current session has no sign-in to the Claude apps gateway. A claude.ai login left over from earlier doesn't meet the requirement. The developer clears the error by running `/login` and finishing the gateway sign-in.